Back from six weeks at sea, Callum, a deckhand, finds his PocketSmith records in a mess. Transactions sit uncategorized, receipts need filing, and he isn't sure his bank data is current.

The Claude marketplace listing for PocketSmith Complete Access groups this work under "Keep things tidy." The connector gives Claude full secure access to PocketSmith data, and the listing names four upkeep jobs: categorize transactions, create new category rules, manage files and sync bank feeds.

Callum can work through his backlog in plain language. He asks for the bank feeds to be synced, has the transactions categorized, and requests new category rules, for which the connector lists `create_category_rule`. For files, the listed tools include `create_attachment` and `assign_transaction_attachment`. A read-only version of the connector also exists for people who don't want Claude ever to modify their data.